A developer at a wholesale distributor is asked to set up reusable document processing for purchase orders and delivery notes. Before starting, she wants the exact names of the tools that build things and put them into use.

The Extend plugin for Claude, listed in the Claude marketplace, includes four creation tools for this: `create_classifier`, `create_extractor`, `create_splitter` and `create_workflow`. They correspond to the jobs the listing describes: identifying document types, pulling out fields and tables, breaking bundles into separate documents, and building workflows. The plugin also includes `classify_document` and `deploy_workflow_version`. Going by the names, she would look to `create_classifier` to tell orders from delivery notes, `create_extractor` for line items, and `deploy_workflow_version` once a workflow is ready.